To make documents readable from a Python MCP server by address, a developer writes a URI template such as `file://documents/{name}` and attaches it to a function whose parameter matches the template variable. Anthropic's mcp-builder skill, in the anthropics/skills repository, demonstrates this in its Python guide with FastMCP, the official MCP Python SDK's high-level framework. The template and the function are joined by the `@mcp.resource` decorator.

```python
mcp = FastMCP("example_mcp")

@mcp.resource("file://documents/{name}")
async def get_document(name: str) -> str:
    document_path = f"./docs/{name}"
    with open(document_path, "r") as f:
        return f.read()
```